**I assumed skills bundled inside a plugin had their own namespace. Why is the Claude Enterprise Plugins API refusing mine over a skill name?**

That assumption fails for plugins in the library marketplace. When such a plugin contains a skill whose name matches an organization skill, the API answers 409 with the error code `skill_name_taken`. You don't have to guess which skill collided, because `error.details.skill_name` names it.

There are two ways out. You can retry with an upload, or a version, that contains no skill of that name. Alternatively, you can remove the organization skill in claude.ai. This code differs from `plugin_name_taken`, another 409, which concerns the name of the plugin itself.